JSON from the `ant` CLI looks nicely highlighted in a developer's terminal, but the colors vanish when he pipes it into a pager while working on a sheet-music search app. That is the default in Claude Platform's command-line tool: standard output gets color only when it goes to a terminal, and a pipe isn't one.

The `--color` flag turns colored output on, and `--no-color` turns it off:

```bash
ant models list --format json --color | less -R
```

Two environment variables interact with these flags. His shell happens to set `NO_COLOR`, and either flag overrides that variable, so `--color` still works for him. `FORCE_COLOR` is different, because neither flag overrides it. If a colleague passes `--no-color` and still sees color, `FORCE_COLOR` is the variable to check.